Go programs that call Claude on Amazon Bedrock through the Anthropic SDK use one of two package paths. A `bedrock-runtime` integration uses `github.com/anthropics/anthropic-sdk-go/bedrock`, and a `bedrock-mantle` integration uses `github.com/anthropics/anthropic-sdk-go/v2/bedrock`. Both paths are replaced in a migration to Claude Platform on AWS, the Anthropic-operated offering whose SDK client is platform-specific and in beta. The Go package to adopt there is `github.com/anthropics/anthropic-sdk-go/v2/aws`.